`cleanupPeriodDays` is the Claude Code setting to raise when you want the file backups behind `/rewind` kept longer in future sessions. Claude Code deletes a session's backups in its retention sweep, by default about 30 days after the session last saved one. A session resumed after that point still shows its checkpoints in `/rewind`, yet rewinding to one of them can fail with the error `No files were restored`.